**Q: So Ramp's agents get read-only keys to things like BigQuery and Datadog, right?**

Right. Boris Cherny, creator of Claude Code at Anthropic, asked in an Office Hours conversation whether Ramp's approach is essentially to go to BigQuery, Datadog or a similar system and give the agent a read-only service key. Ramp CTO Rahul Sengottuvelu answered, "That's right. Yeah, exactly." Ramp Staff Software Engineer Austin Ray added that the company layers "good old fashioned hard controls" on top of that, following the principle of least privilege. He described these as the basics of not even giving the agent the opportunity to do certain things.